**Which webhook event fires when Anthropic restricts or bans one of my user profiles?**

None does. Anthropic doesn't send webhook events when an enforcement action (a restriction or ban on a Claude Platform user profile) opens or ends, so you detect these changes by polling.

List your user profiles at regular intervals with `enforcement_status[]=restricted` and `enforcement_status[]=banned`. On each run, compare every profile's `enforcement_status` and `enforcement_actions` with the values you saw the previous time.

A profile that was in the last result and is missing from the new one has two possible explanations: it now shows no open action, or it was deleted. Its absence alone doesn't tell you which of the two happened.